**Splitting a large change across subagents without git**

Hiroshi leads a team with a large Mercurial codebase. He wants Claude Code to spread a wide-ranging change over several subagents, which split work up inside one session, but his project is not a git repository.

The `/batch` command can run outside a git repository once a `WorktreeCreate` hook is configured. That hook, added to `settings.json`, replaces Claude Code's default git logic for creating worktrees (isolated working directories) with commands of Hiroshi's choosing. Running `/batch` this way requires Claude Code v2.1.281 or later, so he confirms his version first.

Publishing works differently here. Each `/batch` subagent publishes its change with the project's own version-control commands. When a subagent can't open a pull request, it reports what it published instead, so Hiroshi reads those reports to find each change.